Live captions at a language school keep dropping mid-lesson, and the contractor who maintains the captioning server cannot see enough in its output to find the cause. She would also like that output in JSON. Her server runs the SDK for Zoom Realtime Media Streams (RTMS), and the `zoom-rtms` skill in the partner-built Zoom plugin lists three optional logging environment variables for it. `ZM_RTMS_LOG_LEVEL` accepts error, warn, info, debug or trace. `ZM_RTMS_LOG_FORMAT` accepts progressive or json. `ZM_RTMS_LOG_ENABLED` is shown set to `true`.

The skill's example uses `info` and `progressive`. For her investigation she picks other listed values:

```bash
ZM_RTMS_LOG_LEVEL=debug                # error, warn, info, debug, trace
ZM_RTMS_LOG_FORMAT=json                # progressive or json
ZM_RTMS_LOG_ENABLED=true
```

All three are optional, unlike the required authentication pair `ZM_RTMS_CLIENT` and `ZM_RTMS_SECRET`.